A spreadsheet comparing US-only Claude inference across platforms can multiply by 1.1 in four columns: the first-party Claude API, Claude Platform on AWS, Claude Models on Google Cloud (Anthropic managed), and Microsoft Foundry deployments using US Data Zone Standard. Two columns need the partner's own price list, since Amazon Bedrock and Claude Models on Google Cloud (Google managed) price regions independently. The 1.1x factor, defined for Claude 4.6 and later models, is Anthropic's data residency multiplier.